A prediction test is a follow-up use of an interactive canvas in a Claude.ai chat. Claude generates test scatter plots, the user predicts what will happen before dragging a point, and Claude says whether that instinct was right. A regression learner can start one with a prompt such as: "Give me a few test patterns — show me a scatter and ask me to predict what one outlier will do before I drag it."